A business school student writing a case on food delivery companies wants to date the moment when AI coding help started to matter at one of them. DoorDash co-founder and CTO Andy Fang gave two dates in an Office Hours conversation with Boris Cherny, the creator of Claude Code at Anthropic. DoorDash introduced Claude Code, a coding agent, sometime in 2025, and people started using it. Fang put the "true inflection point" later, probably at the beginning of 2026 or late in 2025. Since that point, he said, DoorDash had seen a correlation between adoption of Claude Code and throughput for its teams. The student should record the introduction and the inflection point as separate events, keep Fang's "probably" on the second one, and report the throughput link as a correlation, which is the word Fang used.